**Q: With `ttl_hours: 1` on a Claude apps gateway, do devs log in every hour? And what happens when we offboard someone?**

They don't have to log in hourly. `ttl_hours` sets the session lifetime in the `session` block of `gateway.yaml`:

```yaml
session:
  jwt_secret: ${GATEWAY_JWT_SECRET}
  ttl_hours: 1
```

Claude apps gateway sessions refresh silently before that lifetime expires, so a developer whose account is in good standing keeps working in Claude Code without repeating the browser sign-in at each expiry.

Offboarding shows up at refresh time. After you deprovision the user in your identity provider (IdP) and a session refresh fails, Claude Code prompts that developer to log in again.